**Q: The Zoom webhook hands me a `download_url` for each recording file, so I can just fetch it like any public link, right?**

No. According to the partner-built Zoom plugin in Anthropic's knowledge-work-plugins repository, the `download_url` of a Zoom cloud recording file requires authentication. A comment in its Recording & Transcription guide says so directly: "Download URL requires authentication".

The plugin's examples therefore send an `Authorization` header with a Bearer access token, whether they are downloading a video recording or a transcript. This request is from the transcript example, where `file` is one entry of the recording's `recording_files` list:

```javascript
const response = await axios.get(file.download_url, {
  headers: { 'Authorization': `Bearer ${accessToken}` }
});
```